# Questions from a developer picking a task back up in Claude Code for VS Code

**I opened VS Code this morning and yesterday's conversation isn't listed. Why?**

Check which folder is open. In the Claude Code extension, both Session history and the sessions list display sessions belonging to the open folder. If the conversation began in another folder, open that one.

**What if I started the work on claude.ai?**

Open either list and look in the **Cloud** tab, which holds sessions started on claude.ai. In versions before v2.1.333, the tab to click is **Web**.

**My setup uses the `claudeProcessWrapper` setting. Does that matter?**

It can. If you use `claudeProcessWrapper` and conversations are absent from the lists, updating the extension to 2.1.304 or a later version lets you see them.

**I'm in plan mode and no longer have the plan open. How do I get it back?**

Type `/plan` in the prompt box, which reopens the plan while you're in plan mode. The plan is a Markdown document shown in the editor. You can leave inline comments on it before Claude starts, then go to the approval prompt in the chat panel to send that feedback or accept the plan.

**Is approving the plan my only chance to check the work?**

No, it is the first of three. You can also review each edit at the moment Claude proposes it, or read the changes once they're made. To undo edits, rewind your files to an earlier message in the conversation.